A maintenance planner pastes her Limble secret into the chat "so you can just connect it". The reply has to warn her, and the open question is how to warn without making the exposure worse.

The Claude for Manufacturing plugin answers this in its shared file `secret-config.md`, which instructs its skills: "Never reproduce a credential, token or secret the user typed, in any form: not quoted, not in code formatting, not in a warning, not in a rotation instruction." The skill refers to the string as "the token you pasted."

The file says its clauses close ways this has actually gone wrong. A sentence that names the token while promising not to repeat it has repeated it. So has "revoke `<the secret>` in the admin settings" with the real string filled in. Telling the planner to rotate is right; the string inside that instruction is the leak.